Jonas studies fish immunology, and when he asks an AI for help with an experiment the reply reads like an introductory textbook. When he does explain his setup, he has to explain it all again the next day.

AI Fluency for Scientists, a Claude Academy course in beta, treats this in its section "Give AI the context and goals it needs." The course's explanation is that AIs tend to give generic answers unless they have context about the user's work. The section shows what an AI needs to know to be helpful and how to make that context persist between sessions.

On finishing it, Jonas would have an AI that already knows his research, his methods and his goals, plus five experiments to try with it.